# Decision guide: incognito chat or Memory turned off in Claude?

Claude offers two ways to hold a conversation that skips Claude's memory. One is an incognito chat, a temporary conversation that is saved neither to chat history nor to memory. The other is a regular chat in which "Memory" is turned off in the "+" menu before the first message is sent. Claude won't use or add to memory in that second kind of chat either. The choice depends on what should happen to the conversation afterward.

**Will you want to come back to the chat?** Turn off "Memory". The conversation stays in your chat history. An incognito chat does not, and you can't change your mind midway: once started, it cannot be converted to a regular chat or saved to your history.

**Should Claude find it when searching past chats?** A chat with "Memory" off can still be found when Claude searches past chats from your other conversations. If you want the conversation left out of those searches, choose incognito, because Claude won't pull information from incognito chats when searching previous conversations.

**Does the task need files or code execution?** If you have the new Claude experience, Claude can't create files or run code in incognito chats. A request such as "run this script and give me the results as a file" does not fit incognito mode in that case.

| | Incognito chat | "Memory" off |
|---|---|---|
| Uses or adds to memory | No | No |
| Stays in chat history | No | Yes |
| Reached by past-chat search | No | Yes |

Decide at the start of the conversation, since the "Memory" setting has to be turned off before your first message.